A property-maintenance company gives every building its own long-lived agent notebook. The admin panel needs three actions per building: show the notebook's details, edit them, and remove the notebook entirely. The developer's first guess for the edit action was an HTTP `PUT`.

In Claude Managed Agents (beta), each notebook is a memory store, which is workspace-scoped memory that survives across sessions. All three actions share one URL and differ by method, and the update is a `POST`:

```http
GET    /v1/memory_stores/{memory_store_id}   # GetMemoryStore
POST   /v1/memory_stores/{memory_store_id}   # UpdateMemoryStore
DELETE /v1/memory_stores/{memory_store_id}   # DeleteMemoryStore
```

GetMemoryStore returns the store's details, UpdateMemoryStore changes the store, and DeleteMemoryStore deletes it. Archiving is a separate operation at `POST /v1/memory_stores/{memory_store_id}/archive`, and it can't be undone. Each request needs the `anthropic-beta: agent-memory-2026-07-22` header.